"Request-shape capability" is how mid-conversation system messages in the Claude Messages API are classified for data handling. The feature consists of a `role: "system"` entry inside the request's `messages` array. Such messages pass through the standard inference path, and once the response has been returned nothing is stored server-side. The feature is eligible for zero data retention (ZDR), and that eligibility comes with restrictions for the models designated as Covered Models.